**What Zoom clients 5.10.6, 5.13.1 and 5.13.5 added to the Layers API**

Client 5.13.5, paired with SDK 0.16, introduced `cameraModeMirroring` to the Zoom Apps SDK Layers API. Client 5.13.1, also with SDK 0.16, had introduced Camera Mode. Earlier still, client 5.10.6 added the webview methods `drawWebView()` and `clearWebView()`, which are listed with SDK 0.16.11+ rather than plain 0.16. The Layers API reference in the Zoom plugin (anthropics/knowledge-work-plugins) records these pairings in its version history.